**Before I hook Claude up to nCino: can it go and change settings, and what stops it from doing that without my say-so?**

The nCino MCP can make changes, specifically to feature flags and system properties, but two limits apply. First, configuration changes are restricted to registered sandbox orgs. Second, the tool that runs those changes is annotated as destructive. That annotation exists so that your AI client can require approval before the change is executed. Note the wording: the client *can* require approval first, so the annotation is a signal the client acts on. Within those bounds, an administrator can ask Claude in conversation to change a feature flag or a system property in a registered sandbox.